**Q: Audit checklist, please. Where in a codebase do preserved-thinking breaks hide?**

Look at anything that can alter `system`, `tools` or `messages` between two requests of one conversation. The Claude API's preserved-thinking check, on models such as Claude Opus 5.5 and Claude Fable 5.2, invalidates `thinking` blocks that follow an edit to any of those parts. The paths to inspect:

- the request builder
- compaction or truncation
- reminder or context injection
- media handling
- persistence and resume, meaning anything that re-reads the conversation from a store and re-renders it
- process restart and deploy
- plugin or MCP connection
- sub-agent transcripts
- model switching

Several of these sit far from the code that calls the API, so a review limited to the request builder is incomplete.